**`diligence-grid`: What the Cookbook Supplies and What the Team Supplies**

The `diligence-grid` template in Anthropic's anthropics/claude-for-legal repository is a Claude Managed Agent for batch review of a virtual data room (VDR). Its README divides the work between the cookbook and the deploying team.

| Area | Cookbook supplies | Deploying team supplies |
|---|---|---|
| Deployment | The command `../../scripts/deploy-managed-agent.sh diligence-grid` | Exported `ANTHROPIC_API_KEY`, `BOX_MCP_URL` and `GDRIVE_MCP_URL` |
| VDR connectors | Box and Google Drive, enabled by default | A flipped `default_config` in `agent.yaml` if iManage or Datasite is primary; entries in `mcp_servers` and `tools` with the MCP URL for Intralinks or Datasite |
| Columns | The M&A standard in `corporate-legal/skills/tabular-review/references/ma-diligence-columns.md` | Customization using that file's tech/IP, healthcare, real estate, government contractor or regulated financial additions |
| Files | `./out/diligence-grid-<date>.csv`, `./out/diligence-grid-<date>_sources.csv`, `./out/diligence-grid-<date>-summary.md` | Pipeline delivery to a deal folder, Google Drive, iManage or Box |
| Workbook | CSVs only | Conversion to `.xlsx` |
| Judgment | Heuristic materiality filter and column classifications | Legal review |

Two variables are optional. `IMANAGE_MCP_URL` requires the toolset default to be set to enabled, and `DEFINELY_MCP_URL` supports clause-structure QA of the normalizer pass.

Delivery stays with the team because giving the `grid-writer` worker an upload MCP would undercut the isolation of the Write tier. Conversion stays with the team because headless xlsx output needs a trusted runtime and macro surface that the cookbook deliberately does not assume. Using Claude in Excel, openpyxl or the Google Sheets API, the team follows `corporate-legal/skills/tabular-review/references/excel-output.md`, which specifies hidden `_source` columns, quote-on-hover comments, state-based fills, per-column `Verified` dropdowns, and `_schema` and `_summary` sheets.

Review effort grows with `unclear` + `needs_review` + `answered` cells. An "answered" cell is wrong when the extractor misread the clause, and a contract labeled immaterial may be the one that kills the deal.